**`resultType`, `ttlMs` and `cacheScope` in Skills results**

`resultType: "complete"`, `ttlMs` and `cacheScope` MUST be included in the results of both `skills/list` and `skills/get` in the Model Context Protocol (MCP) Skills extension. The two cache fields describe freshness and sharing, and they do not provide content integrity. An excerpt of a result under protocol revision `2026-07-28` or later, with the skill data left out:

```json
{
  "resultType": "complete",
  "ttlMs": 300000,
  "cacheScope": "public"
}
```